Add Project Tag Value is an endpoint of the Claude Admin API that puts one new value on a project tag key's list of values. It is called with `POST /v1/organizations/apps/project_tag_keys/{project_tag_key_id}/values`. The single path parameter, `project_tag_key_id`, is a string holding the ID of the tag key that should receive the value, and tag key IDs carry the prefix `tkey_`. The endpoint belongs to the Admin API for project tags, which is in beta for eligible Claude Enterprise organizations.